# Choosing between `cwd`, `cli`, and `manifestDeps` for a Claude Code plugin suggestion

Marketplace operators tell Claude Code when to suggest a plugin by setting signals under `relevance.signals` in the plugin's `marketplace.json` entry. Three of those signals look at different evidence, and their matching rules decide which one suits a plugin.

**Choose `cwd` when the plugin belongs to a directory, or should be suggested right away.** No other signal can match before the user's first message. Patterns are compared with the absolute path of the working directory and, for a session inside a git repository, also with its path relative to the repository root. Case doesn't matter and separators are normalized to forward slashes. There's no need to append `/**`: a pattern includes all subdirectories, which makes `infra`, `infra/`, and `infra/**` equivalent.

**Choose `cli` when running a tool is the evidence.** Claude Code keeps one command name per shell command Claude runs, skipping leading environment variable assignments and `sudo` and taking the next token. The limitation is compound commands, which contribute their leading command only. A run of `cd infra && terraform plan` is recorded as `cd`, so it doesn't match `terraform`. If Claude tends to call the tool that way, add another signal alongside `cli`.

**Choose `manifestDeps` when a declared dependency is the evidence.** Each entry takes two JavaScript `RegExp` source strings. `file` selects the manifest by path, case-insensitively, and `pattern` searches that file's contents, case-sensitively. Unlike `cwd`, this signal doesn't normalize path separators. Manifest files larger than 512 KB are skipped.